**Automated provisioning and Compliance Settings**

Automated provisioning never disables an organization's Compliance Settings. In the Claude API, those settings hold the `state` field, which reflects whether the Compliance API is enabled. An organization that wants the Compliance API off can request it by calling `POST /v1/organizations/compliance_settings` with `state` set to `disabled`, a request that can be refused if a feature of the organization requires the Compliance API.